**Stopping a tool call or a prompt from a Claude Code hook**

To prevent a tool call from running, or to reject a prompt the user submitted, have your Claude Code hook script write its explanation to stderr and finish with `exit 2`. The tool call case belongs to the `PreToolUse` event and the prompt case to `UserPromptSubmit`. This only stops the action on events that are able to block. The stderr text is normally the block message, but if the script's stdout also holds JSON with a blocking decision, the reason in that JSON replaces it.

```bash
echo "Blocked: rm commands are not allowed" >&2
exit 2
```